**Using a gcloud access token to test a telemetry destination**

A gcloud application-default access token authorizes a telemetry destination test for Claude on Google Cloud (Anthropic managed). The shell command below prints the token inline into the `Authorization` header, places the Google Cloud project and the destination ID in the URL, and sends a POST with no body:

```bash
curl https://claude.googleapis.com/v1/projects/$ANTHROPIC_GOOGLE_CLOUD_PROJECT/locations/global/claudeOrganization/invoke/v1/organizations/telemetry_destinations/$DESTINATION_ID/test \
    -X POST \
    -H 'Content-Length: 0' \
    -H 'anthropic-version: 2026-10-21' \
    -H "Authorization: Bearer $(gcloud auth application-default print-access-token)"
```

The command runs Test a Telemetry Destination, which sends one test span and reports the destination's answer.